Faster answers are available by lowering effort, at a price in score that varies by benchmark. The smallest loss in one Anthropic comparison was 3.4 points on HLE, for 30% less time on a typical task. DRACO lost 13.3 points and saved 84% of the time, and an internal physics problem set lost 14.0 points and saved 47%. HLE and DRACO used 3 attempts per task, and the physics set used 4. All three compare `low` with `medium` on Claude Opus 5.5.